Storyboard checks at an animation studio run long, and the developer worries that a caller hanging up will take the half-finished job down with it.

Anthropic's sample Python webhook handler for Claude Managed Agents self-hosted workers (beta on the Claude API and Claude Platform on AWS) guards against that while still waiting for the work. It runs the queue-draining coroutine, `run_queued_work()`, as a task and awaits it through a shield:

```python
task = asyncio.create_task(run_queued_work())
try:
    await asyncio.shield(task)
except asyncio.CancelledError:
    return {"status": "shutting down"}, 503
return {"status": "ok"}, 200
```

With `asyncio.shield(task)`, a dropped or timed-out webhook delivery can't cancel the work item; that is left to the sample's `shutdown()` function, which cancels tracked tasks when the process exits. The 200 `{"status": "ok"}` goes out only after the queued work completes. A wait that raises `asyncio.CancelledError` produces 503 `{"status": "shutting down"}`.